**Forwarding settings in Claude Desktop SSH sessions**

`ForwardAgent`, `ForwardX11`, `LocalForward`, `RemoteForward`, `DynamicForward`, `Tunnel`, and `GSSAPIDelegateCredentials` are SSH config settings that Claude Desktop leaves off on its connection to a remote machine, where an SSH session runs Claude Code. What the user's SSH config sets for them makes no difference on that connection. Claude Desktop v4.16336.0 or later also leaves them off in the terminal and for commands that start with `!`. Exceptions exist: some or all forwarding follows the user's SSH config in cases that include a jump host, a `ProxyCommand` that runs `ssh`, and a shared `ControlMaster` connection.